**I assumed the first item in the external keys list would be our oldest key config, but it looks like the one we added last. Is the list reversed?**

What you see is the intended order. The List External Keys endpoint of the Claude API (beta), `GET /v1/organizations/external_keys`, sorts results by creation time with the newest first. The first element of `data` on the first page is therefore the most recently created external key config in your organization.

To reach the oldest config, follow the `next_page` cursor until it comes back null, then take the last element of that final page. The two query parameters, `limit` and `page`, control page size and position. Each object in the example response carries a `created_at` timestamp, which you can use to sort the other way in your own code.